Lucía, a sales representative, asks Claude in a busy Slack thread to do something through a connected tool, and the action needs her sign-off. She would like to give her go-ahead right there, and she wonders what the other people in the thread will see while she decides.

Claude Tag's release of October 14, 2026 changed how this works. When a connector action needs a user's approval, Claude now asks for it instead of refusing. The request appears in the thread as a private card with two choices, Allow once and Deny. Lucía sees the card and picks one. Her colleagues in the thread only see that Claude is waiting on her. The change shipped in the same release that brought beta support for Slack Connect channels, the ones shared with another organization.